`upcoming_runs_at` lists the exact configured fire times of a Claude Managed Agents scheduled deployment (beta header `managed-agents-2026-04-01`), but actual execution does not land precisely on them. The platform jitters each run to distribute load, by up to 15% of the interval between runs. That jitter has a floor of 5 seconds and a cap of 9 minutes. For an hourly schedule, the result is a start as much as 9 minutes late, so a downstream deadline should not assume the listed timestamp.